**Q: New here. What's the full checklist for adding my own data-backed widget to the email-agent demo in anthropics/claude-agent-sdk-demos?**

The demo's UI State and Components System needs four pieces from you:

1. Create a UI state template, which defines the data structure, in `agent/custom_scripts/ui-states/`.
2. Create a React component in `client/components/custom/` that renders that data.
3. Register the component in `client/components/custom/ComponentRegistry.ts`.
4. Create an action in `agent/custom_scripts/actions/` that updates the state.

The action's handler ties the pieces together: it reads and saves the state, then returns the component to render. The included Task Board follows this pattern, with `task-board.ts` as its state, `TaskBoard.tsx` as its component, and the actions `create-task.ts` and `update-task-status.ts`.